Kenji keeps two versions of Xcode on his Mac: Xcode 27 for experiments and Xcode 26.4 for the banking app he ships. When Claude runs his app on a simulated phone, it uses the newer install, and he wants the older one.

The iOS Simulator pane in Claude Code Desktop (public beta, macOS) follows `xcode-select`: with several installs present, the pane takes whichever one that command points at. Kenji switches by selecting the other install by its path in Terminal. His copy lives at `/Applications/Xcode-26.4.app`, so he runs:

```bash
sudo xcode-select -s /Applications/Xcode-26.4.app
```

One step remains after the command. He has to quit Claude Desktop and reopen it so that the pane picks up the newly selected Xcode.